**Connector setup for Claude Tag**

Connectors used with Claude Tag, which is Claude in Slack, are set up and authenticated on claude.ai. Slack has no connector settings of its own. If a connector needs to be connected or reconnected, do it on claude.ai, where your connectors are listed at https://claude.ai/customize/connectors/yours, and then return to Slack to work with Claude.